During a firewall review at a home-care provider, an auditor named Grace asks how a developer's laptop learns that the company's healthcare restrictions are switched on. The company uses Claude Code with the HIPAA configuration, the Claude Enterprise setting for organizations that handle protected health information under a Business Associate Agreement with Anthropic.

The answer is the host `api.anthropic.com`. Claude Code needs it for three things: Claude API requests, telemetry, and the organization policy that tells Claude Code the HIPAA configuration is on.

The network team should allow `api.anthropic.com` through the proxy and firewall over HTTPS on port 443, as a whole host rather than as individual paths. It isn't the only host required: sign-in and token refresh use `claude.ai`, `claude.com`, and `platform.claude.com`.